**My Claude Code Notification hook returns `continue: false` and a `systemMessage`, but the notification still shows up unchanged. Isn't a hook supposed to be able to suppress it?**

Not this one. `Notification` hooks in Claude Code have no power to block a notification or change its content. Claude Code throws away both the `systemMessage` and the `continue` fields in their output, which is why your JSON appears to do nothing. The `terminalSequence` output field does survive: Claude Code still emits it. Treat a `Notification` hook as a place to react to a notification, for example by running an alert script, and not as a filter on it.